**Inside `verify_prompt_for(subtask, result)`**

`verify_prompt_for(subtask, result)` takes a finished subtask and its output and returns instructions for a second subagent whose job is to knock that output down. It belongs to Anthropic's Python orchestration mode example, where `claude-opus-5-6` on the Claude API delegates work to parallel subagents. The verifier reports through the example's `report_findings` tool and checks claims with bash, which runs commands locally with no sandbox.

```python
def verify_prompt_for(subtask: str, result: str) -> str:
    return (
        "Adversarially verify the subagent result below: try to REFUTE it. Re-derive the "
        "claims yourself with bash rather than trusting the result, and look for evidence "
        "that contradicts them. Default to refuted if uncertain. Call report_findings with "
        "summary 'refuted: <why>' or 'confirmed: <why>', citing the file:line or command "
        "output that decided it.\n\n"
        f"""Subtask: {subtask}

Result to verify:
{result}"""
    )
```